Before approving next year's budget, a finance controller wants to see whether a big company has put time and dollar figures on its use of generative AI, so that she can judge what kinds of returns get measured.

The TELUS customer story published by Anthropic lists both kinds. On time, it reported savings of 40 minutes per AI interaction from completing work faster, and more than 500,000 hours saved to date. On money, it reported 47 large-scale GenAI (generative AI) solutions at TELUS that had already driven over $90 million in benefits to date. TELUS is a communications technology company headquartered in Canada that brought Claude into everyday workflows. The hours and dollars are cumulative totals as of the story's writing, so she should not read them as annual figures.